The LeanData MCP is a plugin listed in the Claude marketplace. It connects Claude to two parts of LeanData, Orchestration and Scheduling, and lets people run LeanData by conversation. Its listing names three broad jobs: administering pools, which are the groups of sales reps that work is distributed among, managing meetings, and auditing how records were routed.